# Change log walkthrough: adding `list_calendar_events` to a Claude calendar agent

Anthropic's tool-using agent tutorial (Python SDK, model `claude-opus-5-6`) has a single-tool loop and a multi-tool loop. Going from the first to the second touches the tool list, the request arguments and the loop body.

**Added: a second definition.** The `tools` array, which already holds `create_calendar_event`, gains this entry:

```python
{
    "name": "list_calendar_events",
    "description": "List all calendar events on a given date.",
    "input_schema": {
        "type": "object",
        "properties": {"date": {"type": "string", "format": "date"}},
        "required": ["date"],
    },
}
```

**Removed: the `tool_choice` argument.** The single-tool loop sent the following on its opening request and on every request within the loop. The multi-tool loop passes no `tool_choice` at all.

```python
tool_choice={"type": "auto", "disable_parallel_tool_use": True}
```

**Replaced: first-match selection.** A `tool_use` block is Claude's request to run a tool, and the old code read only the first one:

```python
tool_use = next(block for block in response.content if block.type == "tool_use")
```

One response can carry several of these blocks when Claude has independent calls to make. The new body therefore runs each of them through `run_tool`, the developer's executor function, and returns all outputs together in one user message:

```python
tool_results = []
for block in response.content:
    if block.type == "tool_use":
        result = run_tool(block.name, block.input)
        tool_results.append({
            "type": "tool_result",
            "tool_use_id": block.id,
            "content": json.dumps(result),
        })
messages.append({"role": "assistant", "content": response.content})
messages.append({"role": "user", "content": tool_results})
```

**Outcome.** The agent can now consult the schedule before it creates anything. Asked for a conflict-free, one-hour planning session on Monday, March 30, 2026, Claude reports in the tutorial's expected output that 2pm to 3pm is taken and that it booked 10am to 11am.